"Fractions" is taught across several grades, so the word alone does not identify a standard. The standard matters because it determines which number values appear, which representations are used and what counts as on-grade. A teacher who requests a fractions check with no grade given or inferable is therefore to be asked for it before the check is grounded in a standard. That ordering is an instruction in Anthropic's math skill `k12-check-for-understanding`.